**Turning off Claude Approvals to stop its billed runs**

Turning off Claude Approvals, or deleting its policy files, stops the billed runs that a policy starts, for a repository or for the organization. Follow this order: check how GitHub treats stale approvals, stop requiring the **Claude Approvals** check, turn Approvals off, then dismiss Claude's approving reviews on open pull requests. Code Review then runs by its own settings, and those reviews are billed.